**Webcam or live stream detection with the Ultralytics YOLO plugin: supported?**

Yes, both are in scope. The Ultralytics YOLO plugin in the Claude marketplace has a skill called yolo-inference, which is for testing, running or deploying Ultralytics YOLO inference, meaning running a model on input to get predictions. The listed inputs are images, video, webcams and streams.

The skill applies in Ultralytics Platform and in code. In Platform it covers Platform Predict and dedicated endpoints. In code or a terminal it covers the `model.predict()` method and the `yolo predict` command.